**Organization settings > Data and privacy** in claude.ai (claude.ai/admin-settings/data-privacy-controls) is where an Enterprise plan sets the retention policy for artifacts, the interactive pages that Claude Code publishes from a session. The policy determines how long artifacts are kept before automatic deletion. It accepts separate retention periods for two groups: artifacts that are still private to their author, and artifacts that have been shared.